An online seller of printed T-shirts animates a photo of a model wearing her best-selling design. In the resulting clip the shirt is a slightly different shade and an object in the room has changed. She used Sora 2 through QuickDesign and wants to know what happened.

The QuickDesign skill in anthropics/claude-plugins-community lists this as a known failure mode. Sora 2 Image-to-Video (`sora2-i2v`) takes a single `--image` only and has no reference labels such as `@Image1` or `@Image2`. Without them, the image works as a hint and not as an anchor, so small details like shirt color or room props are sometimes reinterpreted.

The skill calls Sora 2 less reliable for product-fidelity work for this reason. Its recommendation for products is Seedance R2V, the Seedance reference-to-video model, which is where the seller should move this job.